Logging a Claude API call often means recording more than the answer, and the Messages API response supplies several fields for that. The model name is in `model`, and an identifier such as `msg_013mHbppMPd2PrVJzGMZPt2D` is in `id`. In the quickstart's `claude-opus-5-6` example, the value `"end_turn"` appears under `stop_reason`, while `stop_sequence` and `stop_details` are both `null`. Token counts, 21 for input and 305 for output in that example, come as `input_tokens` and `output_tokens` inside `usage`.